A Terraform precondition in the Claude Gateway Cloud Run example (anthropics/claude-code, `examples/gateway/gcp/terraform/`) enforces that no `REPLACE_ME` string is left in the gateway config. Terraform reads that config from `../gateway.yaml`, a gitignored file that is not committed to the repository. Only the template `gateway.yaml.example` is committed, so the first prerequisite before applying is to run `cp ../gateway.yaml.example ../gateway.yaml` and substitute a real value for each `REPLACE_ME`.